The result block for a `code_execution` call has its own timing under programmatic tool calling, the Claude API pattern in which code running in the `code_execution` tool calls the developer's client tools. It is delivered once the code completes. Completion can take more than one exchange, so an application may send `tool_result` blocks, receive further `tool_use` blocks, and answer again before that result block shows up.